**I'm looking at the sample output for listing work items and there are two `type` fields with different values. Which is which, and what else is set in that sample?**

The example response for the Claude API's beta List Work Items endpoint (`GET /v1/environments/{environment_id}/work`) has `type` at two levels. The work item itself carries `type: "work"`. Nested inside it, the item's `data` object holds an `id` and `type: "session"`. The sample item is also in `state: "queued"` and has a `metadata` object whose one entry has a string value. Those parts of the item look like this:

```json
{
  "data": {
    "id": "id",
    "type": "session"
  },
  "metadata": {
    "foo": "string"
  },
  "state": "queued",
  "type": "work"
}
```

The other fields of the item are omitted here for brevity.